Priya, a student making her first open-source contribution, has a fix ready for Anthropic's Rust SDK. She isn't sure where to aim it, and the preview of her pull request lists files that she never touched.

The `CLAUDE.md` file of the anthropics/anthropic-sdk-rust repository covers both points. Pull requests target the repository's default branch, which is `main` in the public repository. Elsewhere, contributors are told not to assume the branch's name, and this command shows it:

```
gh repo view --json defaultBranchRef
```

The unexpected files are the symptom of a stale base, which shows up as unrelated changed files. The file tells contributors to rebase onto the current base before they ask for review. Priya rebases onto the current `main`, targets `main`, and only then requests a reviewer.